Customers of an outdoor-paint retailer ask whether today is warm enough to stain a deck. The store's weather function always needs a place, can optionally take a temperature scale, and understands only two spellings of that scale.

In a Claude API tool definition, `input_schema` expresses all of this. It is a JSON Schema object that defines the parameters the tool expects. For a `get_weather` tool:

```json
{
  "input_schema": {
    "type": "object",
    "properties": {
      "location": {
        "type": "string",
        "description": "The city and state, e.g. San Francisco, CA"
      },
      "unit": {
        "type": "string",
        "enum": ["celsius", "fahrenheit"],
        "description": "The unit of temperature, either 'celsius' or 'fahrenheit'"
      }
    },
    "required": ["location"]
  }
}
```

`enum` lists the two permitted values for `unit`. `required` names only `location`, which leaves `unit` optional. Each property has its own `description`. To make every completed call match this schema, add `"strict": true` to the tool definition.